The owner of a twelve-person translation agency on a Claude Team plan notices that her project managers change the approval mode by hand at the start of each Claude Cowork task. She would like fresh work to open in the hands-off mode already.

The setting for this is **Start new tasks in "Automatically approve" mode**, found in **Organization settings > Capabilities**. It controls whether new chats and tasks can start in "Automatically approve" mode. It is on unless someone turns it off or the companion setting, **Allow "Automatically approve" mode**, is off, so she should confirm that both are on. Timing matters too: the setting takes effect as "Automatically approve" rolls out as the default on Team plans, so new tasks may not begin in that mode until the rollout reaches her. Users who have already picked a mode keep it.